Two kinds of gap in a Schwab read must be reported in `notes`, according to the Claude for Financial Advisors plugin. One is an unreadable page: some Schwab lists are delivered page by page, and Claude has to follow them to the end before using them for a field. The other is a rejected account, which Claude identifies by its masked number and does not fill in with a different account's data. Multi-account Schwab tools list those rejected accounts under `invalidAccounts`.